Problem awareness, platform awareness and task delegation are three components that belong to a single competency in the AI Fluency Framework. That competency is Delegation, the D listed first in the 4D Framework that Claude Academy teaches in AI Fluency for Students. It works together with the remaining three competencies, namely Description, Discernment and Diligence, to build AI Fluency.